A colleague whose Claude account uses `name@example.com` won't get into an app that's in testing if you entered `name+test@example.com` for them, because those are separate addresses. Typing the right address with different capitalization would have worked. This exact but case-insensitive matching is how the Claude Console's **Test users** list works for OAuth apps that use Sign in with Claude, a beta service.